**What are dynamic workflows, and should everyone get them?**

*There's a "Claude Code dynamic workflows" item in our Enterprise role settings. What does it unlock, and is there a catch?*

That capability in a Claude Enterprise custom role gives members access to dynamic workflows in Claude Code. With them, Claude can carry a large engineering task from start to finish within a single session. Migrations, audits, and codebase-wide bug hunts are typical examples.

The trade-off is time and usage: such runs can last for hours, and they use more tokens than a typical session. Because it is its own capability, you can grant it in the roles of teams doing that kind of work and restrict it elsewhere.